**Keeping Claude on our own documentation site**

*We run a product help assistant on the Messages API and want web fetch to read our two sites and nothing else. What's the setting?*

Set `allowed_domains` in the web fetch tool definition. Claude then fetches only from the domains you list:

```json
{
  "type": "web_fetch_20250910",
  "name": "web_fetch",
  "allowed_domains": ["example.com", "docs.example.com"]
}
```

The opposite approach is `blocked_domains`, which names domains never to fetch from, for example `["private.example.com"]`. Choose one of them, since `blocked_domains` cannot be combined with `allowed_domains`. For your case the allowlist is the fit. Restricting fetches to known safe domains is also one of the ways to limit the data exfiltration risk that web fetch carries when Claude processes untrusted input alongside sensitive data.